A solutions consultant is drafting a proposal for a client whose native app already uses Zoom video. The client wants a new Unity version and asks him to confirm in writing that it will do everything the existing app does.

He should check before agreeing. The Unity Video SDK skill in the partner-built Zoom plugin, part of Anthropic's knowledge-work-plugins repository, carries two notes on this point. The first is that the "Unity wrapper version may lag native SDK versions." The second follows from it: "Validate feature availability before promising parity with native platforms."

The wording is "may lag", so a gap is possible, not certain. In practice he lists the features the client depends on and validates each one for Unity before committing. The skill links the Unity documentation at https://developers.zoom.us/docs/video-sdk/unity/ and the API reference at https://marketplacefront.zoom.us/sdk/custom/unity/index.html.